**Policy block wording in the `/plugin` panel**

`/plugin` is the command typed inside a running Claude Code session to open an interactive plugin panel. When you install from it, a block from your organization's managed settings can appear in other forms, such as:

```text
Plugin "<name>" is blocked by your organization's policy and can't be installed
Can't install "<name>": dependency "<dep>" is blocked by your organization's policy
```

Take these to your administrator, as with the `cannot be installed` form of the message.